An IT administrator named Desmond looks after the machines in a university teaching lab. Instructors want students to work with Claude Code only in conversations they are watching, with nothing carrying on once a terminal closes. So far he has relied on a poster asking students not to leave tasks running.

Claude Code can turn off background agents entirely, together with agent view, the research preview screen opened with `claude agents` for dispatching background sessions. There are two switches, and either one works:

- Set the `disableAgentView` setting to `true`.
- Set the `CLAUDE_CODE_DISABLE_AGENT_VIEW` environment variable.

An individual can use either on a personal machine. Desmond needs the rule to hold across the lab, and administrators can enforce it through managed settings. If a student later reports that agent view won't open even after `claude update`, these two switches are the things to check.